The head of a data team wants evidence that a model will question a suspiciously tidy result of its own rather than report it as a discovery.

Optiver's market-data evaluation supplies one case. The global trading firm gives models trade messages from several feeds and asks which are worth combining; converting the messages' nanosecond timestamps to floating-point types rounds them and creates a false timing pattern. Claude Opus 5.5 noticed that its first calculation produced an unusually regular pattern. It checked the original timestamps, found the rounding and reran the comparison at full precision. It earned 96.3% of available marks against 93.2% for Claude Opus 5, used 39% fewer output tokens, and ranked first of the eight models Optiver tested. Anthropic's article "How to evaluate new models: four best practices from six teams" reports these results.